**Feature checks before moving a self-hosted agent server to another backend**

A feature can go missing without any error when a self-hosted Claude Managed Agents server gets its model responses from a different backend, so confirm what the target supports first. Model and region can affect support too, which makes the provider's documentation worth reading. The backend might be the Claude API (`anthropic`), `bedrock`, `vertex`, `foundry`, or a model gateway you run yourself (`gateway`, which has a `format` setting as well). Those names are the values of `inference.provider`.